Model support in Claude's Messages API has one status, "Available", and it applies to all models. No Claude model is left out of this direct prompting interface. A request picks the model through the `model` parameter, as this Python SDK call does with `claude-opus-5-6`:

```python
import anthropic

message = anthropic.Anthropic().messages.create(
    model="claude-opus-5-6",
    max_tokens=1024,
    messages=[{"role": "user", "content": "Hello, Claude"}],
)
print(message)
```

Other supported values include `claude-sonnet-5-6` and `claude-haiku-5-5`.